"The numbers" is the metrics block in the output template of growth-pulse, a skill in Anthropic's Small Business plugin. It has five lines, covering revenue, leads, win rate, ad return and sentiment. In the placeholders, a delta is the change against an earlier period.

```
**Revenue** — <value>, <delta> · <channel breakdown in one line>
**Leads** — <count>, <delta> · <top source>
**Win rate** — <percent>, <delta>
**Ad return** — <multiple> on <spend> · <cost per lead, with trend>
**Sentiment** — <score>, <delta> · <dispute or churn signal>
```